**When I add documents to a Claude project, does Claude take in everything in them, pictures included, or only the words?**

For files uploaded to a project's Files section, Claude performs text extraction only. The one exception is multimodal PDFs, meaning PDFs whose visual elements are handled along with their text. A DOCX or HTML file in a project therefore contributes its words but not the pictures embedded in it. If the visuals matter, PDF is the format to use. Keep the page count in mind as well: Claude analyzes images, charts and graphics in PDFs of 100 pages or fewer, and reads only the text of longer ones.